Skills, one of the components that a Claude Cowork plugin can contain, are step-by-step playbooks that Claude loads automatically when a task matches. Anthropic's Claude Cowork product guide illustrates the idea with a "contract review" skill. Such a skill might tell Claude which clauses to flag, what the team's standard fallback positions are, and how to format the redline.